**Q: Which role do I use to send a tool's output to Claude? I was about to write a "tool" role message.**

Use the `user` role. In the Claude Messages API, the output travels as a `tool_result` content block inside a user message, and its `tool_use_id` must match the `id` of the `tool_use` block in which Claude requested the call. In Python, with `tool_use` being that block:

```python
import json

result = {"event_id": "evt_123", "status": "created"}

result_message = {
    "role": "user",
    "content": [
        {
            "type": "tool_result",
            "tool_use_id": tool_use.id,
            "content": json.dumps(result),
        }
    ],
}
```

The result here is a dict, so `json.dumps` turns it into a JSON string for the block's `content`. Send this message after Claude's tool-calling turn in the follow-up request.